A quantitative analyst has been assigned to check a pricing model that another team built. She has to confirm that the reported numbers can be obtained again and that the written description matches what the program really does, all without altering the other team's work.

Anthropic's guide "The AI investment firm" describes this task as model validation, one part of risk management in the middle office, and names Claude Code as the tool. In the guide's description, Claude Code works with read-only access. It reproduces the model results, and it compares the documentation against the code. Both pieces of work are done for validation reports. For her assignment, the reproduction addresses whether the numbers hold up, the comparison addresses whether the description is accurate, and the read-only access fits her requirement to leave the other team's work unchanged.